**Total beginner question: I see `edc` and `efs` and keep mixing them up. Which one tells me if my customer is approved for Enterprise Frontier Safeguards?**

You want `programs.efs`. The letters stand for Enterprise Frontier Safeguards (EFS), and that field on the customer's user profile holds the status and features for the program you're offering. Read it by retrieving the profile with `GET /v1/user_profiles/{id}`.

The similar-looking `programs.edc` field reports Enterprise Data Controls, which a platform can't offer to its customers. It doesn't apply to a platform offering EFS, so leave it out of your approval logic and out of anything you show customers about their EFS status.